A work item's `secret`, capitalized `Secret` in C# and Go, decides whether a self-hosted Claude Managed Agents worker (beta) will run a session that has memory stores attached. While memory support is enabled on the worker, a work item that arrives without it fails; the worker does not fall back to running the session with no memory. If your own code launches the worker, forward the work item's secret to it.